What is the shortest Python that sends Claude request traces from every workspace to a monitoring gateway? A developer at a beekeeping-advice app asks this after deciding that metadata is enough for her dashboards.

She can create an OpenTelemetry destination with the Anthropic Python SDK. A destination tells the Claude API which OTLP endpoint receives its spans, one for each model request and each tool use that the API runs, and how to authenticate there.

```python
client = anthropic.Anthropic()

destination = client.organization.telemetry_destinations.create(
    endpoint_url="https://gateway.example.com/otlp",
    headers={"authorization": "Bearer YOUR_OBSERVABILITY_API_KEY"},
    traces={"content_mode": "metadata_only"},
    workspaces={"type": "all"},
)

print(destination.id)
```

The `content_mode` value selects metadata only, and `{"type": "all"}` covers all workspaces. This call goes to the Admin API and needs admin credentials. Once delivered, the data is held outside Anthropic by the service she chose, under that service's retention and access controls.